A Claude Managed Agents agent managed with Anthropic's Terraform provider can, by default, define inline agents at the time it spawns session threads. The setting that allows or forbids this is `inline_agents`, found at `multiagent.multiagent_20261001.subagents.enabled.inline_agents` in the `anthropic_beta_agent` resource. Dropping it from the Terraform configuration does not restore the default, because whatever value is in effect stays in effect. To switch the ability back on after disabling it, state the value explicitly.

```terraform
multiagent = {
  multiagent_20261001 = {
    subagents = { enabled = { inline_agents = { enabled = {} } } }
  }
}
```